# Worked example: a refactor while the laptop sleeps

Priya runs an SSH remote session from Claude Desktop 6.6395.0 to a Linux host, where the Claude Code engine runs. Her administrator set `allowedWorkspaceFolders`, and `builtinToolPolicy` sets `Bash` to `ask` by its bare name. She requests a refactor, leaves the app open, and lets the laptop sleep.

**A file edit.** Claude Desktop normally checks each read, search, and edit first. About 10 seconds pass without an answer, so the engine checks the path against the list in force when it started. Linux and macOS hosts allow this for engines started by 6.6395.0 or later. The file is inside an allowed folder, so the edit proceeds, subject to read-only entries and the permission mode. A path outside the folders would fail, as would an edit outside the worktree if the session ran in its own git worktree.

**An MCP call.** Claude calls a tool on a managed MCP server that runs on Priya's device. It fails after about 30 seconds.

**A `Bash` call.** This one waits for approval, up to a week, before failing. Versions before 6.6395.0 wait 10 minutes. Without such a prompt, the engine would finish its turn (Claude's work until it finishes responding) and idle, able to start again when a `/loop` task came due or a background command ended.

**Morning.** The laptop wakes, Claude Desktop rejoins the running engine, and the approval prompt appears. Had she quit and reopened the app during the wait, the call would have been refused. The remote server held the latest output in a 16 MiB buffer; if the whole conversation can't load, she sees "Some output produced while you were disconnected may be missing here."